Four questions help size up a migration away from Claude Fable 5. Does the code force a tool choice? Does it edit earlier turns and then send thinking blocks back? Can a conversation return to Claude Fable 5, which can't read its successor's thinking blocks? Does it declare `computer_20251124` anywhere other than Amazon Bedrock? Each yes points to a breaking change in Claude Fable 5.2. Adaptive thinking is still always on, and the API surface, tokenizer, output limits and context window are unchanged. The model ID to send in place of `claude-fable-5` is `claude-fable-5-2`.